Two teammates build a Claude-powered tool that tags bug reports. One is happy to let prompt edits land and look at the scores later. The other wants to see every edit before an eval run starts.

The `/claude-api hillclimb` loop, which makes a change each round and reruns a fixed eval, supports both styles. By default the agent applies each round's change itself and the user reviews the result afterward. The alternative is for the agent to show each round's diff and wait for a yes or no before it runs. The team picks one when approving the plan, and the choice is stored as `approve_each_round` in `_state.json`, the loop's state file. For the default, apply-then-review behavior, the entry is:

```json
{ "approve_each_round": false }
```